**Limiting what Claude can do with an API credential**

An admin who wants Claude, working in Slack, to read from an API without writing to it can restrict the credential to read-only methods. Confining it to a single path prefix or a single host is also possible. These restrictions tighten a baseline that holds when the environment is Anthropic-hosted: the hosts listed at the time of adding are the only destinations the credential is sent to. All of these controls apply to credentials provisioned for Claude Tag, with self-hosted Agent Proxy sessions treated separately.